**I keep hearing coworkers say "I made a custom artifact in Claude." What is that, exactly?**

A custom artifact is an interactive page that Claude builds from scratch for one person's request. Typical examples are a tracker, a quiz, a planner or an intake form. You describe the page your work needs, and Claude produces a working first version that opens beside your conversation, so you can look at it while you keep talking to Claude. Every artifact also gets its own link. That link is what makes it useful to a group: you can share the artifact with your team, and everyone can work in it together.